Task 3 Verification is the valuation portion of the input checklist for Task 5 (Report Assembly) in Anthropic's initiating-coverage skill. It asks whether the valuation analysis is complete, whether a price target has been determined, and whether a BUY/HOLD/SELL recommendation is set. It also requires a discounted cash flow (DCF) analysis with a sensitivity table and a comparable companies analysis with a statistical summary.